Enterprise Data Controls, in beta on Claude Platform, lets an organization turn off Anthropic Human Review on Anthropic-managed storage. Anthropic Human Review is the review of automated safety monitoring findings by a small team at Anthropic. Enterprise Frontier Safeguards (EFS) serves a different purpose: it lets the organization bring its own storage and do its own review. Eligible enterprise organizations on Claude Platform can get both by accepting the terms from the Programs page in the Claude Console, at platform.claude.com/settings/programs.